Which organization answers a Plugins API read depends on what the request says and on where the key came from. If the request names none, the key's home organization, meaning the one it was created in, is read. Keys lacking an organization of their own must always name one. The way to name it is the `organization_id` query parameter, which all `GET` endpoints of this Claude Enterprise API accept and which write requests cannot carry.